One request, one day: Claude Code usage metrics are rolled up per day and returned for a single date at a time. A dashboard comparing September 8 and September 9, 2025 therefore queries each date separately:

```text
/v1/organizations/usage_report/claude_code?starting_at=2025-09-08
/v1/organizations/usage_report/claude_code?starting_at=2025-09-09
```

The query parameter that picks the date in the Claude Code Analytics API is `starting_at`, a required UTC date written as YYYY-MM-DD.